When loopback is open in Anthropic Sandbox Runtime (srt) on Windows, one loopback port remains blocked, and the test connects that must fail are aimed there. An additional connect has to succeed, against a loopback listener that the library binds for this purpose. Connects made under a deny-only copy of the token, or while impersonating the anonymous token, are unfenced; srt reports them and does not refuse to start over them. All of these checks belong to the per-session network probe in `initialize()`.